A legacy plugin command for Cowork is a Markdown file at `commands/command-name.md` with optional YAML frontmatter. Anthropic's create-cowork-plugin skill lists four frontmatter fields, none of them required. `description` is a brief text shown in `/help`, under 60 characters. `allowed-tools` is a string or array of tools the command can use. `model` overrides the model with `sonnet`, `opus` or `haiku`. `argument-hint` documents expected arguments for autocomplete.

```yaml
---
description: Review code for security issues
allowed-tools: Read, Grep, Bash(git:*)
argument-hint: [file-path]
---
```